**`Shell command failed for pattern "..."` in Claude Code skills**

`Shell command failed for pattern "..."` is the error Claude Code shows when an injected shell command in a skill fails. An injected command is a `` !`<command>` `` placeholder in `SKILL.md` that Claude Code runs and replaces with its output before the skill reaches Claude. The error means that the entire invocation was aborted, not only the placeholder that failed, and Claude never sees the skill content for that invocation. The message includes the command's output.